**How do I pull an existing memory store into my Terraform config?**

Use the `anthropic_beta_memory_store` data source in the Anthropic Terraform provider. The provider is in public beta, and its only official source address is `anthropics/anthropic`. The data source retrieves a memory store that already exists, meaning a named container for agent memories, and it has one required argument: `memory_store_id`, a string ID of the form `memstore_...`.

```hcl
data "anthropic_beta_memory_store" "example" {
  memory_store_id = "memstore_..."
}
```

Replace the placeholder with your store's real ID. Because the provider is beta pre-release software, breaking changes may later require updates to your configuration.